Managing the TSP accounts of a Zoom user takes five operations in the Zoom API: add, get, update, delete and list. The partner-built Zoom plugin in anthropics/knowledge-work-plugins gives one base OAuth scope per operation, in that order:

```
tsp:write:tsp_account
tsp:read:tsp_account
tsp:update:tsp_account
tsp:delete:tsp_account
tsp:read:list_tsp_accounts
```

Any of them can also appear with `:admin` or `:master` appended, as in `tsp:write:tsp_account:master`. The list comes from the TSP table of the plugin's granular scopes reference.